Olga's team switched test runners last week, but the project instructions that Claude Code loads still describe the old one. She has been hunting through her home directory and the repository, trying to remember where each instruction file lives so that she can fix the outdated line.

Claude Code has a command for reaching those files directly:

```
/memory
```

Running `/memory` lets her open and edit the CLAUDE.md files and auto memory files. CLAUDE.md and auto memory (`MEMORY.md`) both load into the context window before she types her first prompt. If she wants to know which of these files loaded in the current session, `/context` lists them. She can then use `/memory` to open the right one and replace the reference to the old test runner.